A game studio's tools programmer shares a Claude Code plugin with colleagues, and most of them never create a configuration file. He wonders whether his script should stop with a complaint in that case or carry on.

The complete parsing example from the plugin-settings skill, in Anthropic's plugin-dev toolkit, carries on. It reads a `.claude/plugin-name.local.md` settings file, and it does not treat the file's absence as an error. The script tests for the file, assigns hard-coded defaults when it isn't there, and continues:

```bash
SETTINGS_FILE=".claude/my-plugin.local.md"

if [[ ! -f "$SETTINGS_FILE" ]]; then
  # Use defaults
  ENABLED=true
  MODE=standard
  MAX_SIZE=1000000
else
  # Parse frontmatter
  FRONTMATTER=$(sed -n '/^---$/,/^---$/{ /^---$/d; p; }' "$SETTINGS_FILE")
fi
```

Those three values belong to the sample. With them, a colleague who has no settings file reaches the rest of the script with the plugin enabled, in `standard` mode, with a maximum size of 1000000.